The source-extract component of Claude for Financial Advisors, a Claude Cowork plugin for advisors, pulls one system's data for one household that has already been identified. It returns that data as a filled field schema. A skill that needs several systems read at once, such as email, CRM and portfolio, dispatches source-extract once per source.